**Q: Which streaming event has the text I show to users? Claude on Vertex AI.**

ContentBlockDelta. When streaming is enabled, Claude delivers its response as a series of events, and the ContentBlockDelta events are the ones that carry the chunks of actual generated text. They repeat as generation continues, each bringing another small piece of the reply, and their content is what your application displays. The other event types mark structure: MessageStart and ContentBlockStart announce that a message and a content block are beginning, while ContentBlockStop, MessageDelta and MessageStop report that the block and the message have finished. A display loop that handles raw events should therefore take its text from ContentBlockDelta.